**Q: I'm about to put a few agents on a daily schedule for the first time. What are the usual ways people waste money doing that?**

Shahboz Ibragimov, a business development representative on Anthropic's Japan team who runs scheduled agents on Claude Managed Agents (beta), named three common mistakes in an October 16, 2026 post. One is adding to existing instructions rather than updating them. Another is giving agents more context than they need for their tasks. The third is running every job on the biggest model at the highest effort level, where effort means how long the model thinks before it answers. According to him, the waste adds up in both cost and reliability, because scheduled agents run every day whether anyone is watching or not.